**Q: I've traded commodities for years and mostly care about arbitrage. Does the Kpler connector for Claude have just one catch-all tool for that?**

It has six. The Claude marketplace listing for the Kpler MCP connector shows these arbitrage tools:

- `kpler_get_arbitrage_benchmarks`
- `kpler_get_arbitrage_combinations`
- `kpler_get_arbitrage_products`
- `kpler_get_arbitrage_regions`
- `kpler_get_arbitrage_timeseries`
- `kpler_get_arbitrage_timeseries_rolling`

All six share the prefix `kpler_get_arbitrage_`. Four end in benchmarks, combinations, products and regions, and the remaining two are time series tools, one of them with the suffix `_rolling`. Traders are among the Kpler users for whom the connector is built, and each of these tools gives Claude read-only access.